After working out with Claude why subscription revenue dipped in spring, a product manager named Mei wants her teammates to read the whole explanation, charts included, without scrolling through her chat.

The Zebra BI plugin for Claude has the `story-artifact` skill for that step. It turns a data story, the plugin's arrangement of one key message with supporting messages and charts, into one shareable Claude artifact page with its Zebra BI charts. The page contains the key message, the KPIs (key performance indicators), one section per supporting message with its chart, and where to look next. If Mei's story has four supporting messages, her page has four such sections, each with its own chart, and she shares that one page.